**Comparing two plugin-dev skills: hooks and MCP servers**

Among the 7 specialized skills in the Plugin Developer Toolkit (plugin-dev), a toolkit for building Claude Code plugins, the claude.com marketplace listing spells out the coverage of two in detail: hook development and MCP server integration. The remaining skills address plugin structure and settings, slash command creation, agent development, and skill authoring.

| | Hook development | MCP server integration |
|---|---|---|
| Coverage is organized by | hook event type | kind of MCP server |
| Named items | PreToolUse, PostToolUse, Stop | stdio, SSE, HTTP, WebSocket |
| Further items | 6 other event types | none listed beyond the four |
| Sample question that loads it | "how do I create a PreToolUse hook?" | "how do I set up an MCP server?" |

Hook development therefore spans nine event types in all: the three named ones, PreToolUse, PostToolUse and Stop, plus 6 others. MCP server integration spans four kinds of server, namely stdio, SSE, HTTP and WebSocket.

Both skills are reached in the same manner. Asking plugin-dev a question on the topic loads the relevant skill automatically. The mechanism also extends past these two skills: a question such as "what's the best plugin structure?" brings in the relevant skill in the same way.